**Sessions moved from a classic project keep their label**

Moving a session from a classic project into one in Claude's new projects experience doesn't relabel it. The Claude Compliance API (Claude Enterprise) returns most such sessions under the `project_ids[]` filter with the original value, for example `cowork_remote`, rather than `claude_projects`. Scheduled task runs that have a separate session likewise retain theirs, which is `null` for a Claude Code task. The field holding that label is `product_surface`.